**Q: Hunting through `SessionCreateParams` for a way to use the `auto` permission policy with Claude Managed Agents in Java. Am I looking in the right spot?**

Look at the agent toolset instead. The policy is a default setting on the toolset that you attach when creating the agent. Build a `BetaManagedAgentsAutoPolicy`, pass it to `.permissionPolicy(...)`, and give the resulting default config to the toolset builder:

```java
BetaManagedAgentsAgentToolset20260401Params.builder()
    .defaultConfig(BetaManagedAgentsAgentToolsetDefaultConfigParams.builder()
        .permissionPolicy(BetaManagedAgentsAutoPolicy.builder().build())
        .build())
    .build()
```

Check your `anthropic-java` dependency too, since `auto` requires Java SDK 2.63.0 or later. With `auto` in effect, a tool call can pause for your approval, so your event-streaming loop needs to answer those pauses. Unattended runs should answer `deny`, and the loop should never allow every paused call.